**Tracking the organization's Cowork Agent setting**

Turning an organization's Cowork Agent on or off is recorded among the compliance activities that the Claude API lists at `GET /v1/compliance/activities`. The entry may include two boolean-or-null fields, `previous_value` and `current_value`, and code should allow for either to be missing because both are optional. Enabling produces `OrgCoworkAgentEnabled` (type `org_cowork_agent_enabled`), while disabling produces `OrgCoworkAgentDisabled` (type `org_cowork_agent_disabled`).

```
GET /v1/compliance/activities?activity_types[]=org_cowork_agent_disabled
```